**What "not yet" means on the Quality Register page**

A *not yet* on the Quality Register page of the claude-for-manufacturing plugin marks a null field: the skill that wrote the row did not know the value at the time and left it empty instead of writing something. Investigation fields, for example, become known only once `root-cause-capa` drafts the 8D, whereas NCR fields and status are available as soon as `ncr-writeup` produces the nonconformance report. This rule, that the skill knowing a field at that moment writes it, comes from the quality register record contract in Anthropic's claude-plugins-official repository.